**Q: Claude Science: what is it, and can it be used for diagnosis?**

Claude Science is Anthropic's application for every digital step of life science, and it is in beta. Anthropic built it to run next to the scientist's data and to produce results that can be traced, reproduced, and defended. On diagnosis the answer is no: Anthropic's Claude Science product guide states that the application is intended for research use and is not designed for clinical or diagnostic decision-making. That limit covers both clinical decisions and diagnostic ones, so the traceable, reproducible results it aims to produce are meant for research work.